Workload authorization grants (WAG), the beta feature through which a self-hosted Claude Managed Agents server obtains an OAuth access token for each agent, don't exist in release 0.17 or earlier. Rolling back to such a release affects both the server and its clients. The server can't start while `agent_identity.wag` is set. The release also refuses the `self-hosted-2026-12-01` beta on environment and skill requests, so clients must stop sending that beta.